A rewritten prefix ahead of the breakpoint, a model that strips prior-turn thinking blocks while thinking is on, and a single turn that adds more than 20 positions all produce the same symptom in Claude prompt caching. Instead of writing only the latest turn, each Claude API request writes almost the entire conversation to cache. The symptom is visible in `usage` as a `cache_creation_input_tokens` value close to the conversation's full size, request after request.